The follow-up user message in a mixed Claude API turn, where Claude called a server tool and a client tool in parallel, has one permitted kind of content: `tool_result` blocks for the client calls. The API reads any block placed after those results, text included, as a signal that the assistant turn has ended. Extra input for Claude belongs in its own user message, sent after the turn completes.

```json
{
  "role": "user",
  "content": [
    {
      "type": "tool_result",
      "tool_use_id": "toolu_01PjgRJLbXrXEMZwDNYLnBqk",
      "content": "Linux demo-host 6.8.0-52-generic x86_64 GNU/Linux"
    }
  ]
}
```